A school district's developer, Grace, already has a working function that looks up weather warnings. She wants a language model in a client such as Claude for Desktop to be able to call it, and she needs the wiring.

In the Model Context Protocol (MCP), functions that the model can call are tools. With the TypeScript MCP SDK (2.0.0 or higher), she registers one on an `McpServer` instance through `server.registerTool(name, config, handler)`. In the official weather server example, the config holds `title`, `annotations`, `description`, `inputSchema` and `outputSchema`:

```typescript
server.registerTool(
  "get_alerts",
  {
    title: "Get Weather Alerts",
    annotations: weatherToolAnnotations,
    description: "Get weather alerts for a US state.",
    inputSchema: z.object({ state: z.string().length(2) }),
    outputSchema: alertsOutputSchema,
  },
  async ({ state }) => {
    // Grace's lookup logic goes here
  },
);
```

`weatherToolAnnotations` holds behavior hints for hosts, and `alertsOutputSchema` is the zod schema of the result; both are defined earlier. The async handler receives the input arguments, here `state`.